A Claude Console organization's tax or VAT ID can be supplied at either of two points. The first is sign-up, while the organization is being created, although the option to enter the ID there is offered only for some locations. The second is any point after the organization exists, when the ID can be added for the first time or an existing one can be updated from the organization's settings in the Console.